**Markdown to Word: from pasted text to an editable document**

Markdown is a way of marking up plain text, and Markdown to Word is a plugin that turns such text into a Word document. It is listed in the Claude marketplace at claude.com/marketplace/plugins/markdown-to-word, where the page carries an "Add to Claude" button.

The user begins by pasting something in. The listing gives three examples of input: notes, a README, and an answer from the chat. What comes back is a .docx file, the format that Word opens and edits.

According to the listing, four kinds of structure arrive in that file as real elements: headings, tables, footnotes and equations. The user can go on editing all four in Word. Someone who pastes a README containing section headings and a table, for instance, receives a document in which the headings are real headings and the table is a real table, both open to further changes.

Word is not the only output. The same text can also be made into an EPUB book, as the listing states: "An EPUB book of the same text is possible too."

Pagespool makes the plugin. Its developer tier in the marketplace is Verified, a label that refers to the developer: Verified plugins come from developers whose identity Anthropic has verified.